**From served event to Merkle tree, step by step**

Four steps take an Access Transparency event from the Activity Feed to a value that can be checked against the transparency log (beta, Claude Compliance API). First, select the fields of a schema version from the served event. Second, serialize them with the JSON Canonicalization Scheme, RFC 8785, and encode the text as UTF-8. Third, prepend the single version byte, which yields the leaf entry. Fourth, hash it as `SHA-256(0x00 || entry)`. Nodes higher in the Merkle tree combine two children as `SHA-256(0x01 || left || right)`. Both formulas come from RFC 6962, and the result of step four is the leaf hash.